**I figured the Agent Proxy just forwards traffic and my runners are throwaway. Is there really anything on those disks worth guarding?**

There is, on all of them. With Claude Code's self-hosted Agent Proxy (public beta), the proxy VM's disk holds the proxy's keys and any secrets stored there, so that VM has to be protected.

Runner disks need protection as well, and so does the disk of the orchestrator, the component used for on-demand runners. They can contain the environment secret, or code and transcripts from other sessions. In practice, identities that sessions can use must not be able to read or copy the disks, snapshots, or VM images of the proxy, other runners, or the orchestrator.